Which departments are using Claude, and what is it costing? A developer at a city bike-share operator has been asked to feed usage and cost numbers into the company's reporting tool, and so far he takes screenshots. The operator runs its customer chat feature under a Claude Console (Claude Platform) organization, and office staff work in Claude Enterprise (claude.ai).

Usage and cost reports can be fetched programmatically for both organizations. For the Claude Console organization, the route is the Usage and Cost Analytics API. The Claude Enterprise organization has two routes: the same Usage and Cost Analytics API, and the Claude Enterprise Analytics API. He can therefore build on the Usage and Cost Analytics API for both accounts, and consider the Claude Enterprise Analytics API for the claude.ai organization alone. The two organization types authenticate with different Admin API keys.